A matching CA fingerprint does not yet clear a Claude Enterprise MCP tunnel for testing during the switch to a certificate authority (CA) that setup added. On Helm, wait until no old pod remains. On Docker Compose, wait until each added host has the new server certificate from the first host. Test the tunnel with a tool call only after that. For research preview tunnels, these instructions start at release 3.0.0.